Custom fields and their options each have create, deactivate and delete tools in Claude: `create_custom_field`, `deactivate_custom_field` and `delete_custom_field` for fields, and `create_custom_field_option`, `deactivate_custom_field_option` and `delete_custom_field_option` for options. Related transaction and accounting tools are `attach_receipt`, `code_transaction`, `create_accounting_dimension` and `delete_accounting_dimension`. Every one of them is listed for the Pliant connector, which links Claude to the Pliant corporate card and spend management platform.